**A half-built dataset disappears after a resume**

Picture an Agent Skill that has written part of a large dataset when the Claude Messages API pauses it and returns the `pause_turn` stop reason. The application sends the paused response back with the same Skills, yet the earlier files are gone. The cause is that the second request ran in a new container, which happens whenever the continuation does not name the original one. The missing piece is the container ID from the paused response, `response.container.id` in Python, which belongs in the same `container` object as the Skills.

```python
container={
    "id": response.container.id,
    "skills": [{"type": "anthropic", "skill_id": "xlsx", "version": "latest"}],
}
```